**Prefix checks on thinking blocks and system prompt edits**

Prefix checks on thinking blocks can cause a 400 error on the Claude API when the system prompt is edited in a conversation that sends an earlier thinking block back. This applies to Claude Fable 5.1, Claude Opus 5.5, Claude Sonnet 5.5 and Claude Haiku 5.5. Anthropic's October 2026 prompt cache tests did get such edits accepted: those requests left `prefix_mismatch_behavior` unset, and the API let their failing thinking blocks through.